The satellite-components firm already has a data loss prevention (DLP) scanner, and a developer there is sketching how to put it in front of Claude. His sketch has three outcomes: pass, refuse, or mask the matched words and pass. It also assumes screenshots get scanned.

Inference hooks, available to Claude Enterprise organizations, fit the core of this plan. Anthropic sends the conversation transcript to the firm's AI security server before inference. The server forwards it to the DLP scanner and denies prompts that carry regulated or classified material, with the user-facing reason in `deny_reason`.

Two parts of the sketch have to go. Verdicts are allow or deny, so rewriting or redacting a prompt is not supported. And the prompt data sent to the server has no raw file or image bytes, so prompt checks don't inspect image-only content such as a screenshot of a document.